**View, create and str_replace result fields in code execution**

`text_editor_code_execution_view_result`, `text_editor_code_execution_create_result` and `text_editor_code_execution_str_replace_result` are the results of file operations in the Claude API code execution tool. A view result carries `file_type`, `content`, `num_lines`, `start_line` and `total_lines`. A create result carries `is_file_update`, which tells whether the file already existed. An edit result carries `old_start`, `old_lines`, `new_start`, `new_lines` and `lines`, the last in diff format.

```json
{
  "type": "text_editor_code_execution_create_result",
  "is_file_update": false
}
```